A backend engineer maintains a scheduled job that has Claude draft invoice reminders for an accounting product. After hearing that a teammate's web page was refused by the Claude API, she wonders whether her job needs a special header or faces the same refusal.

Whether it does depends on the `Origin` header. The Claude API has two rules for browser traffic. One requires `anthropic-dangerous-direct-browser-access: true` on direct browser requests. The other is a block on browser requests caused by some organization and workspace settings, such as Legacy zero data retention (Legacy ZDR) and HIPAA readiness. Both apply only to requests that include `Origin`.

Browsers add `Origin`, which is why her teammate's page fell under these rules. Server-side HTTP clients normally leave it out. Provided her job's requests carry no `Origin` header, neither rule touches them, and she has no reason to add the browser-access header.